**I figured each turn of a message thread was an independent request, so I drop the top-level `cache_control` on short turns. Is that safe?**

It isn't, because turns of a thread are tied together. A message thread (beta on the Claude Messages API, `thread` field, header `message-threads-2026-08-12`) has fixed fields that must stay the same across its requests, and the top-level `cache_control` is one of them. To cache each turn, send it on every request.

The error for changed fixed fields is a 400 with `error_code` `thread_fingerprint_mismatch`. Two things resolve it: keep the fixed fields as they were and continue, or start a new thread with `"thread": {"type": "create"}` and the full conversation when you want the new settings.